A dynamic workflow run in Claude Managed Agents (beta) is limited to 1,000 agents. The limit matters most for jobs with per-item reviews, where a second agent checks each item and so adds about one more agent per item. When such a job could go over 1,000, have each agent take several items instead of one.